Session-scoped scheduled tasks in Claude Code poll on a timer. That makes them the alternative to channels, the research preview feature in which an MCP server pushes events into your running local session and Claude reacts to them. Choose scheduled tasks when you want timed polling, and choose channels when the outside system should push its events to Claude.